Every morning at 08:00 UTC, a Slack bot at a design agency is supposed to post how many staff used Claude yesterday. Its author notices that the newest numbers he can get at that hour are always for the day before yesterday.

The bot reads from the engagement and adoption endpoints of the Claude Enterprise Analytics API, which cover user activity, summaries, projects, skills, and connectors. Each returns a per-day snapshot for the date given in the request. A day's data typically arrives by about 13:00–13:30 UTC on the following day, a 1-day lag. Before that point, the latest available day is usually 2 days before the current UTC date.

At 08:00 UTC on a Wednesday, Monday is therefore the usual latest day. He can move the post to later than 13:30 UTC, or keep the morning slot and report the older date.